**Capacity planning: we have three teams that each want around 400 recurring agent jobs. Does each team get its own allowance?**

The allowance is per organization. Claude Managed Agents (beta, `managed-agents-2026-04-01`) allows a maximum of 1000 scheduled deployments per organization, where a scheduled deployment is an agent run on a recurring cron schedule that creates a session each time it fires. Three teams in one organization at 400 deployments each come to 1,200, which is 200 over the limit. To go beyond 1000, contact Anthropic support and ask for more.